**`best_effort` and repeated server tool charges**

`best_effort`, a redemption mode of Claude Platform's fallback credit (beta), has a cost risk. Some credit tokens issued with a refusal must continue the response, meaning the retry sends the refused partial output back so that another model carries on from it. If the retry skips that step, `best_effort` serves it anyway. Server tools then run a second time and are billed a second time. The `strict` mode rejects the same retry with a 400 error.